Nobody on the sales-assistant team touches conversation history, yet a reviewer flags a risk in their Claude Sonnet 5.6 migration. The assistant gets its CRM actions from a vendor's MCP server, and that vendor sometimes adds or renames actions without notice.

The reviewer is right, because tools belong to the prefix that the API verifies. When a request to Claude Sonnet 5.6 includes a thinking block from an earlier turn, the system prompt, the tools and all prior messages must match what preceded that block originally. If the vendor ships a new action in the middle of a conversation, the tools differ, and by default the request fails with a "bound to a different conversation" 400 error.

For any MCP server whose tool list can change, pin the list before switching to Claude Sonnet 5.6, and then test outside a batch.